The MuleSoft MCP server's tool list in the Claude marketplace includes three tools with "governance" in their names: `fetch_governance_services`, `fetch_governance_service_report` and `delete_governance_strategy`. Two of them begin with `fetch` and one begins with `delete`. They are among the 24 tools that the MuleSoft plugin listing names for this Model Context Protocol (MCP) server, whose stated purpose is governed access to an organization's APIs, agents, MCP servers and large language models.